**Removing an old Console admin key**

*Question:* Rotated our Claude Console admin key. Where do I delete the old one? Is it the API keys page?

*Answer:* Go to the **Admin keys** page in the Claude Console, at https://platform.claude.com/keys/admin-keys. That is where a Console Admin API key, the organization-owned secret used to manage a Claude Console organization, gets deleted. The **API keys** page you mentioned lists Developer API keys, which are the ones that call Claude through APIs such as Messages, Files, and Managed Agents. Before deleting the old admin key, confirm that your program has been switched to the new one and that its calls are succeeding.